The primary sweep of the contracts skill in Anthropic's Claude for Healthcare plugin holds no tools at all. Each document is read by a one-shot extraction session spawned with every tool disabled:

```
--disallowed-tools "*"
```

Such a session can emit findings and nothing else. Reader agents, the skill's subagents, run only for the rescue pass and on surfaces that have no `claude` CLI.